"Which revision of the proofreading helper is our lead agent set up to start?" asks Marta, a release manager at a publishing house. She wants an identifier and a number for her release notes.

Both appear in `anthropic_beta_bedrock_agent`, the data source of the public-beta Anthropic Terraform provider that reads a Managed Agents agent on Amazon Bedrock. The list `multiagent.coordinator.agents` names the agents that a coordinator may spawn as session threads. Each entry contains an `agent` object with two read-only fields: `id`, a String, and `version`, a Number. The fields sit one level down, under `agent`, and not directly on the entry. For a single-threaded agent, `multiagent` is null.

```hcl
data "anthropic_beta_bedrock_agent" "editor" {
  agent_id = var.agent_id
}

output "helper_versions" {
  value = [
    for a in data.anthropic_beta_bedrock_agent.editor.multiagent.coordinator.agents :
    { id = a.agent.id, version = a.agent.version }
  ]
}
```